`injection_location` controls where the secret of an environment variable vault credential is substituted for its placeholder. In the Claude API's beta Update a Credential endpoint, it sits inside `auth` when `type` is `"environment_variable"` and has two optional booleans. `body` substitutes the secret when the placeholder appears in the request body. `header` substitutes it when the placeholder appears in a request header value.

```json
{
  "auth": {
    "type": "environment_variable",
    "injection_location": {"body": false, "header": true}
  }
}
```